An IT administrator at a design firm rolled out a new version of an in-house meeting app over the old one. Staff now report that sharing no longer works. The app is built on the Zoom Windows Meeting SDK.

According to the Zoom plugin's deployment guide in Anthropic's knowledge-work-plugins GitHub repository, a share function that stops working after an upgrade is caused by old CPT components that are still registered. The fix is to run this command before installing the new version, with administrator privileges:

```cmd
cptinstall.exe -uninstall
```

The order matters: the command comes first and the new installation second. The guide, based on SDK v6.7.2.26830, says this ensures that users who had an older package can use the share function normally, and it recommends including the command in the app's upgrade process.